`cma-with-repositories` is the helper script that clones a session's repositories before a worker starts on a self-hosted Claude Managed Agents server. Leaving it out doesn't stop the session: the worker goes ahead and runs it without a repository, and no error reaches the client. Keep the script in front of the worker's command, as in `cma-with-egress cma-with-repositories ant beta:worker run ...`.